A systems administrator keeps a calendar of everything that needs renewing: domains, certificates, licenses. She has just given Claude access to the company's Atlassian Cloud issues and wiki pages and asks whether this belongs on the calendar too.

It does. The Claude Tag **Jira & Confluence** connector authenticates with an Atlassian API token, and those tokens expire, with a maximum lifetime of one year. She should plan to create a new token and rotate the connector's credential before the old token lapses. To make the replacement, she signs in as the dedicated Atlassian account that Claude uses and creates a token at `id.atlassian.com/manage-profile/security/api-tokens`, without scopes, as the **Jira & Confluence** entry requires. Atlassian displays a token only once, so she stores the new one somewhere retrievable.